**Q: A blog post told me to start a back-and-forth chat with Claude using `unstable_v2_createSession`. What does it do, and should I use it in a fresh TypeScript Agent SDK project?**

Skip it for new work. The function belonged to the experimental V2 session API, which TypeScript Agent SDK 0.3.142 removed, and 0.2.x is the last version that has it. On 0.2.x it creates a new session for multi-turn conversations:

```typescript
function unstable_v2_createSession(options: {
  model: string;
  // Additional options supported
}): SDKSession;
```

It accepts one options object containing a `model` string such as `"claude-opus-4-7"`, plus additional supported options, and returns an `SDKSession` on which you call `send()` and `stream()` for each turn. In a fresh project, call `query()` and pass an `AsyncIterable<SDKUserMessage>` to hold a multi-turn conversation.